**Q: Why put so much care into a tool's JSON schema? I always treated schemas as boilerplate, and I'm wondering whether it matters for Claude on Amazon Bedrock.**

A: It matters because the schema acts as a contract between your code and Claude. When Claude decides to use your tool, the schema ensures that it knows exactly what information to provide and in what format. With a `get_weather` tool, for example, the `inputSchema` inside the `toolSpec` states that `location` is a required string and gives examples of valid formats such as "London,UK". Your function expects certain arguments, and the schema is how that expectation reaches Claude. This clear communication between the two sides is what makes tool use reliable and effective.